Claude asked an event-ticketing backend to generate a seating chart but left out the venue. The handler threw an exception, the Python program quit, and a finished sales report that was about to be sent vanished with it.

In a loop for async tools on the Messages API, where slow calls are answered as `"running"` and completed later, leaving at that point loses Claude's response and any late results already collected. A missing input, an unknown tool name or a tool's own exception should each become a `tool_result` with `"status": "failed"`:

```python
try:
    results.append(first_result(call.name, call.id, call.input))  # your dispatcher
except Exception as error:
    results.append({"type": "tool_result", "tool_use_id": call.id,
                    "content": f"{type(error).__name__}: {error}",
                    "status": "failed"})
```

Inside the dispatcher, return the same shape with content such as "Missing input: venue" or "Unknown tool: " plus the name. The loop then continues with the next request.